**To be safe I add `"toolset_name": "browser"` to all my tool results, including my custom tools. Harmless, right?**

No, the Claude API checks that field in both directions. A `tool_result` answering a call to a member of the browser use toolset (`browser_toolset_20260801`), such as `left_click`, must carry exactly `"toolset_name": "browser"`. Omitting it or sending another value gives `invalid_request_error`. Putting `toolset_name` on a result whose call wasn't a member call triggers the same error, so results for your custom tools must leave it off. A correct member result looks like this:

```json
{
  "type": "tool_result",
  "tool_use_id": "toolu_01EgTXj1FjE2FCTt2zNFWLao",
  "toolset_name": "browser",
  "content": [{ "type": "text", "text": "Clicked element ref_5." }]
}
```

Error results for member calls echo the field too.